The demand-draft skill in the claude-for-legal litigation-legal plugin reads `## Side` in the practice profile, because a demand letter is an assertion of a claim. Plaintiff / claimant is the skill's default posture. For defense / respondent users, who may send a counter-demand, a demand for contribution or a demand in an unrelated matter, it confirms the posture before drafting. For both / varies, it asks which posture applies on each draft, since tone and default signer may differ.